`managed-agents-2026-04-01` is the value of the `anthropic-beta` header on raw HTTP calls to Claude Managed Agents. Three more common headers travel with it: `anthropic-version` for the API version, `x-api-key` for the API key, and `Content-Type` for the JSON body. Raw calls suit a developer who needs HTTP requests directly or who works without an SDK.

```
Content-Type: application/json
x-api-key: your-api-key
anthropic-version: 2026-10-21
anthropic-beta: managed-agents-2026-04-01
```